A 512-pixel square PNG of 1 MB meets the logo requirements for a Linked billing (beta) OAuth app on Claude Platform, while a 128-pixel one is too small. The limits are 256 to 2,048 pixels a side, square shape, PNG or JPEG, and 2 MB at most. Uploading saves it immediately and replaces the initials customers would otherwise see. The homepage, by contrast, needs a click on **Save changes** on the **Appearance** tab.